Mateo, a freelance web developer, has been asked to show live activity from a client's Zoom meetings on a dashboard. His plan is to do everything in the browser, with no server at all, and he is about to start coding.

The RTMS 5-Minute Preflight Runbook in the partner-built Zoom plugin (anthropics/knowledge-work-plugins) would stop him at step one. It describes Zoom RTMS as backend-first media ingestion. A frontend is optional, and when there is one, it should consume what the backend outputs, over WebSocket, SSE or something similar. The runbook says that if an implementation assumes frontend-only RTMS behavior, the first move is to redesign it.

For Mateo, that means building a backend that ingests the media, then having the dashboard read the backend's outputs instead of handling RTMS by itself.